Nothing looks odd in the list that a greenhouse automation developer pulls up: three Slack channels and one workspace. Still, her edit to Claude's instructions fails with `400` `bundle_attachment_not_supported`.

She listed the targets of a Claude Tag Bundle through the Claude Tag API (beta, Claude Enterprise organizations only). A Bundle target records one Bundle attached to one Slack channel or workspace, and most unsupported attachments have no target, so the cause might be missing from her list. The API can change a Bundle attached to channels, group direct messages, workspaces, or Slack defaults (Claude Tag's **Slack** page in claude.ai). A channel rule, which applies a Bundle to channels by name, is harmless too. Most other attachments are unsupported, such as one to a project or a whole Enterprise Grid. She should ask an organization owner or Claude Tag admin to make the edit in claude.ai.